In the TRES Finance plugin for Claude Code, the `tres-erp-rule-suggestions` skill handles income and expense strategy in Step 4b by asking about groups of transaction tags. Its sample questions include "These deposit tags — each maps to its product liability account?" and "These clearing tags (SWAP, BRIDGE, INTERNAL TRANSFER) — all to Swap Clearing?" A third asks the user to confirm expense tags that have matching accounts in the chart of accounts. Claude flags any tag with no obvious account match so that the user can clarify it.